An online shop owner needs her agent to sign in to a supplier's site, and she asks whether the password she types could end up in the agent's memory.

Anthropic designed Claude Duet not to see passwords entered in its sign-in form, browser cookies, or the sign-in tokens for connected apps, and it can't save them to its memory. These credentials pass through separate machines that the model can't access. The approvals and safety checks that govern what Claude Duet does run on those machines too.

The approach comes from Claude Managed Agents, the infrastructure Anthropic builds and operates for businesses running agents in production. Claude Duet keeps credentials separate from the agent in the same way. The protection for her password concerns the sign-in form; Claude Duet can still come across credentials in an email or a message.